**Assigned and unassigned usage in project reports**

Assigned usage is usage tied to a project at the moment it occurs, and Claude Platform's usage and cost reports by project (beta header `analytics-usage-cost-2026-08-24`) keep it in that project. Unassigned usage has no project when it happens. It arises in two ways: from some sessions, for example a Cowork session started on claude.ai or a chat in Chat and Cowork unified, and from the period before a session was added to a project. Chat and Cowork unified is the offering that brings Cowork's features into claude.ai chat.